# Tuning an Alert: "Thinking Rate Dropped" on a Claude Agent Dashboard

An operations team tracks the share of Claude API responses that contain a `thinking` block. Counting those blocks is the right measurement, because their presence confirms that Claude thought on a request. The alert built on that count needs care, as a low figure has several explanations.

**Normal variation.** In a tool loop, Claude weighs the need to think afresh on every request. A response may lack thinking ahead of a tool call or following a tool result, and neither gap is a fault.

**Request mix.** The bulk of the reasoning typically lands in the first request after user input. Requests that do nothing but process tool results can go without thinking whatever the effort level. Setting effort to `xhigh` or `max` offers no guarantee for them. Charting the two kinds of request separately keeps long loops from distorting the overall figure.

**Configuration.** Two `thinking` types yield no reasoning before the first call or after a result. Under `"disabled"`, no thinking comes back at all. Under `"between_tools"`, progress updates return with text after a tool result, and those updates are not reasoning.

**A real defect.** The case worth paging someone for is a `thinking` setting that differs between a tool call and the request returning its result. Error counts won't reveal it, since the API accepts the request. It serves the request with thinking off and can strip thinking blocks that would leave the turn invalid. Cached messages also miss, so a simultaneous fall in cache hits points to this cause. The fix is to hold one setting for the entire assistant turn and apply a new one after the loop finishes.